A contractor named Elise joins a bank's engineering group and tries to add her favorite plugin catalog to Claude Code on the company laptop. It is refused, and she retypes the git address three ways without success.

The wording of the refusal tells her where the problem is. Claude Code installs plugins from catalogs called marketplaces, and it can turn down a git address for different reasons. `Invalid git URL` means the address failed Claude Code's own check, either for an unsupported protocol or because git could read it as a different server or folder than it shows. That case is fixed by rewriting the address as the message says.

Elise's message says `is blocked by enterprise policy` instead. That refusal comes from her organization's settings, so those settings are where the cause lies.